**Inspecting and updating organization API keys from Python**

An administrator's script can read one API key, change one, or list them with the Anthropic Python SDK's beta organization methods. Reading uses GET and changing uses POST, both on /v1/organizations/api_keys/{api_key_id}, and each yields a `BetaAPIKey`. Listing uses GET /v1/organizations/api_keys and yields a `SyncPage[BetaAPIKey]`. Creating a new key and deleting an existing one are not among this resource's operations. The three available methods are `retrieve`, `update` and `list` on `client.beta.organization.api_keys`.

```python
all_keys = client.beta.organization.api_keys.list(**params)
one_key = client.beta.organization.api_keys.retrieve(api_key_id)
changed = client.beta.organization.api_keys.update(api_key_id, **params)
```